**Division of responsibilities when a customer holds the EFS bucket**

Ownership questions come up quickly once a platform's customer keeps their own bucket under Enterprise Frontier Safeguards (EFS). This reference sorts them by party.

**The platform**

- Links a workspace to that customer alone. The workspace has the customer's bucket attached, along with the customer's key if they have one.
- Sends the customer's traffic through that workspace.
- Gives up one action: after a workspace uses the bucket, the platform can't delete its storage destination.

**The customer**

- Assigns a team to review their Safety Cases, which are among the records in the bucket that the team can read. In this arrangement the review belongs to the customer's team.
- Plans to keep the bucket and any key.
- Plans to keep Anthropic's access to the bucket and to any key.

**Who feels a failure**

Consider a platform with three customers. Two of them use the platform's key and bucket, and the third holds a bucket and key of their own. Should the platform's key or bucket fail, both of the first two customers are affected, because a platform-side failure reaches every customer whose traffic uses those resources. Should the third customer's key or bucket fail, the effect usually stays with that customer.

A second customer who wants their own bucket does not share the third customer's workspace, since each such workspace is linked to a single customer.